A candle maker who sells online looks at last month and finds that the sales total in his store does not match the money that reached his bank. He cannot say where the difference went.

The month-end-prep skill in Anthropic's small-business plugin is built with this problem in mind for Shopify sellers. It treats Shopify settlement reconciliation, the matching of what the store paid out against what the ledger recorded, as a first-class leg of the month-end close. The reason it gives is that Shopify orders, payouts and fees each land differently, which makes Shopify a common source of unexplained gaps. The mapping is in the skill's `reference/v2_sources.md` file. The skill surfaces the flags it finds and never voids or modifies a ledger transaction directly, so the candle maker makes any corrections in the ledger himself.